**Q: Which event in a Claude Messages API stream marks the moment a web search begins?**

Look for a `content_block_start` event whose content block has the type `server_tool_use`. In a streamed response from `claude-opus-5-6` with the `web_search_20250305` tool, it looks like this:

```sse
event: content_block_start
data: {"type":"content_block_start","index":1,"content_block":{"type":"server_tool_use","id":"srvtoolu_014hJH82Qum7Td6UV8gDXThB","name":"web_search","input":{}}}
```

The block has four fields. `type` is `server_tool_use`, which differs from the `tool_use` type that opens a call to a tool you defined yourself. `id` identifies this call, and here it is `srvtoolu_014hJH82Qum7Td6UV8gDXThB`. `name` is `web_search`. `input` is an empty object at this point, so the opening event tells you a search is starting but doesn't yet contain the query.